**Incident review: two server faults found on connector launch day**

This illustrative review follows a team whose connector had just received the **Continue with Claude** dialog box, the entry point for sign-up from a connector. Signing in with Claude is in beta.

**Detection.** An engineer ran the check from the live listing. She used a Pro account (Free, Max, or Ultra also qualify) that had neither the connector nor an account in the product, in a browser logged out of the product. She added the connector, clicked **Continue with Claude**, and expected the pages she had seen on the claude.ai test page. The connection didn't complete.

**Containment.** The team asked Anthropic support to turn off the dialog box during the repair, which is the step to take whenever this test fails.

**Fault 1: the redirect never happened.** After a form post, the browser remained on the team's own page. Their Content Security Policy had a `form-action` directive, which can block the redirect. They added two entries to it: `https://auth.claude.com` and the origin of Claude's `redirect_uri`.

**Fault 2: Claude's request disappeared.** With the redirect working, the person came back to the server and Claude's authorization request was no longer there. This symptom has two known causes, and the team had both:

| Finding | Change |
| --- | --- |
| Session cookie set to `SameSite=Strict` | Set it to `SameSite=Lax` |
| Server resets the session at login | Carry Claude's request over to the new session |

**Retest procedure.** Each repeat had to start as a new user, so the engineer removed the connector from Claude, deleted the test account in the product, and logged out before every attempt.